**I'm going through the LawVu tools available in Claude. Are there any for conversations on a matter, and do they include deletion?**

There are four, and two of them are deletion tools. LawVu, whose platform for in-house corporate legal teams includes matter management, lists these matter conversation tools in the Claude marketplace:

- `create_matter_conversation`
- `create_matter_conversation_message`
- `delete_matter_conversation`
- `delete_matter_conversation_message`

The names pair up: there is a create tool and a delete tool for a conversation, and a create tool and a delete tool for a message within one. LawVu says that access through Claude is scoped to each user's own permissions and record access in LawVu.